Lot descriptions at an auction house come from a batch job that swaps its identity provider's JWT for a short-lived Anthropic token. One morning the swap fails, and the developer cannot decide whether to read the response body or open the Claude Console.

The swap is a Workload Identity Federation (WIF) token exchange at `POST /v1/oauth/token`, and the HTTP status settles the question. With `400 invalid_request_error`, the response message names the problem directly, so the developer reads the body and fixes the request. With `401 authentication_error`, the message is always `Authentication failed` and adds nothing. The deny reason for a `401` is recorded on the attempt's entry in the Console's authentication history:

```text
https://platform.claude.com/keys/workload-identity?tab=history
```

Logging both the status and the message lets the job's alert point to the right place.